Tokens can be visible to a TLS-intercepting forward proxy in front of a Claude Enterprise MCP tunnel, but MCP requests and responses are not. That traffic has a second TLS session of its own, running from Anthropic to the stack's proxy (`mcp-proxy`) within the connection being inspected. Any setup token is readable whichever way the proxy is configured. The connect token and the tunnel hostnames become readable too when every connection is inspected. The decision that controls this is the inspection choice: exempt the tunnel client, or inspect all connections.